**Choosing between cloud tasks, Desktop tasks and /loop in Claude Code**

*New to Claude Code here. I keep seeing different ways to schedule things and can't tell which one I'm supposed to use. Is there a simple rule?*

Claude Code gives you three ways to schedule recurring or one-off work, and each has a customizable schedule. Choose by what the job depends on:

- **Cloud tasks** are for work that should run reliably without your machine.
- **Desktop tasks** are for work that needs access to your local files and tools.
- **`/loop`** is for quick polling during a session that you have open.

A recurring job that must run while your laptop is off belongs in a cloud task. Watching a build while you work is a case for `/loop`.